**Q: Our Zoom callback sometimes arrives with a `code` but no `state`. I told the team we should throw those out and start the login over. Am I being too strict?**

You have it right. The OAuth runbook in the partner-built Zoom plugin for Claude (in the anthropics/knowledge-work-plugins GitHub repository) says that if a callback has a `code` but the `state` parameter is missing or invalid, you should reject it and restart auth.

That rule belongs to the runbook's state parameter guardrail, which has two other parts. Always generate and verify `state` for Zoom user OAuth flows. Expire the state value quickly and consume it only once. The runbook's quick probes reflect the same rule: a healthy redirect callback receives both a `code` and a valid `state`.